# How to allow the Claude Desktop agent helper in Santa on macOS

These steps apply to Claude Desktop on third-party (3P) on Macs that run Santa, a binary-authorization tool. The agent helper is the signed binary that runs chats, tasks, and Code sessions for the app.

**1. Note the signing identity.** The helper is Developer ID signed and notarized with these values:

* Team ID: `Q6L2SF6YDW` (Anthropic PBC)
* Signing ID: `com.anthropic.claude-code`

**2. Create the rule.** Add a `TEAMID` allow rule for `Q6L2SF6YDW`. That one rule continues to cover the helper across version updates.

**3. Know the two places the helper starts from.** The regular location includes the version and the build:

```
~/Library/Application Support/Claude-3p/claude-code/<version>/<build-id>/claude.app/Contents/MacOS/claude
```

A Code session can instead start the helper from a copy at a second location:

```
~/Library/Application Support/Claude-3p/claude-code-fixed/<a or b>/claude.app/Contents/MacOS/claude
```

The second path does not change when the helper updates. Because it is stable, macOS doesn't ask the user to approve screen capture again after each update.

**4. Make sure the copy is covered.** The copy carries the same Team ID and Signing ID as the helper, so a rule based on signing identity, like the one from step 2, already allows it. If your tooling allows the helper by path instead, allow the entire `claude-code-fixed` folder.

**5. Adjust for standard installs.** On a Mac with a standard (non-3P) install, the regular helper sits under `~/Library/Application Support/Claude/` rather than `Claude-3p`, followed by the same subpath.